**The top-line numbers for a plant's morning meeting**

Scrap valued at standard cost is treated as an estimate, and any caveat sits on the number it qualifies. Alongside scrap stand downtime minutes, OEE (overall equipment effectiveness) shown with availability, performance and quality, and good output measured against plan. Total output is added next to good output when the two are not equal. Together these make up the headline figures on the page from `daily-production-report`, the morning report skill of Claude for Manufacturing.